A beekeeping co-op's hive-health advisor starts every chat on Claude Sonnet 5.6 and escalates puzzling colony losses to Claude Fable 5.2. The developer wants the earlier line of thought to survive the handoff and asks whether the starting model matters.

It does. The reasoning a model produces travels in thinking blocks, and what happens on a switch into Claude Fable 5.2 or Claude Mythos 5.2 depends on the origin:

- **From most models:** the reasoning is kept.
- **From each other:** moving between Claude Fable 5.2 and Claude Mythos 5.2 keeps it too.
- **From Claude Sonnet 5.6 or Claude Opus 5.6:** it is dropped.

The co-op's setup is one of the two exceptions. The developer can accept the drop or begin chats on a model whose reasoning carries over, after confirming that the chosen model is among those.